**Worked example: a serious effect in a device trial**

Suppose a device trial's protocol adopts the example text from the template in Anthropic's clinical-trial-protocol skill. A participant has a serious adverse effect on health that is associated with the device, and the investigational plan never identified it.

**Step 1: classify it under the device text.** The template cites 21 CFR 812.3(s). An unanticipated adverse device effect is a serious adverse effect on health or safety, a life-threatening problem or a death, caused by or associated with a device and not previously identified in nature, severity or degree of incidence in the investigational plan or application, supplementary ones included. Any other unanticipated serious device-associated problem relating to subjects' rights, safety or welfare also qualifies. If no application or supplement identified the effect either, it fits, and the template says the definition of an unanticipated problem could include it.

**Step 2: apply the Office for Human Research Protections (OHRP) criteria.** In general, OHRP counts an event as an unanticipated problem involving risks to participants or others when all three hold. The event is unexpected, it is related or possibly related to participation in the research, and it suggests greater risk of harm than was previously known or recognized.

**Step 3: consider corrective actions.** The template's examples give the team these options:

- Modify inclusion or exclusion criteria to mitigate the newly identified risk.
- Implement additional safety monitoring procedures.
- Suspend enrollment of new participants, or halt study procedures for those already enrolled.
- Revise informed consent documents to describe the newly recognized risk.
- Give previously enrolled participants additional information about it.